Twelve Claude workers are inspecting a bike-share app's pricing rules. On Monday a dead connection freezes the whole job, and on Tuesday one worker's exception kills it. These are different failures, and Anthropic's orchestration mode example (Claude API, Python SDK, `claude-opus-5-6`) has a separate guard for each.

For the freeze, each API call made by a subagent, one of the parallel workers, passes `timeout=REQUEST_TIMEOUT_SECONDS` (600 in the example) to `client.messages.stream`. A dropped connection then degrades that subagent and leaves the run moving.

For the crash, the fan-out that dispatches subagents catches the exception and returns an error string in place of that subagent's result. A sketch of the pattern, with illustrative message wording:

```python
def run_one(prompt: str) -> str:
    try:
        return run_subagent(model, prompt)
    except Exception as error:
        return f"(subagent failed: {error})"
```

Here `run_subagent` is the example's per-subtask agent loop.